# Questions and answers: sending text to Claude from anywhere in iOS

These answers cover "Ask Claude," the App Intent in Claude for iOS that sends questions and tasks to Claude without opening the Claude app. It is available on iOS 18 and above.

**Do I need a shortcut to send selected text to Claude?**
No. Select the text and use the Share menu to pass it directly to Claude.

**What if I have no text selected, only a question?**
Ask Siri to "Ask Claude," and Siri will prompt you for a message. You can also type "Ask Claude" in Spotlight search and send the query from there.

**When is a shortcut worth building?**
It helps when you attach the same instruction every time, such as a request for a summary. In the Shortcuts app, tap "+", add the "Share" action and choose an input type, then add the "Ask Claude" action with a prompt like this one:

```
Please summarize the following text: [Shortcut Input]
```

Give the shortcut a name such as "Summarize with Claude." Adding it to the Share Sheet is optional and makes it easy to reach. Afterward, select text anywhere in iOS, tap Share, and choose the shortcut to receive the summary.

**Which model answers?**
The default model you see when opening the Claude app handles the request, whether you use the intent directly or through a shortcut.

**Do these messages count against my limit?**
Yes. Messages sent through the "Ask Claude" intent count toward your overall usage limit. Interactions started from the Claude widget on the Home Screen or in Today View count as well.